The invoice-chase skill, from Anthropic's Small Business plugin, sorts customers into three scores according to their payment history:

| Score | Criteria |
|---|---|
| `good-payer` | Paid on time or early in ≥ 75% of invoices |
| `occasionally-late` | Paid late in 25–50% of invoices, or fewer than 3 invoices on record |
| `repeat-late` | Paid late in > 50% of invoices |

"On time" means that payment was received on or before the invoice due date. The score decides the tone of the customer's reminder email.